# Marking and Reporting Before and With Dolly: A Comparison

Anthropic's case study of Dolly, a company whose platform gives UK teachers Claude-powered grading and reporting through Amazon Bedrock, contrasted ordinary teacher workflows with those on the platform. It set the comparison against a finding from the National Foundation for Education Research that workload pressures had brought UK teacher supply to a critical state.

| Task | Before Dolly | With Dolly |
|---|---|---|
| Marking quizzes for a class of 30 | 1.5 to 2 hours | Instant, with detailed feedback for each student |
| Recording and reporting performance | Most teachers rely on basic applications that pull generic comments from pre-written libraries | AI-generated narrative summaries, which cut report writing time by 50% |

The account of generic comments comes from Owen Morgan, Dolly's co-founder and CTO. He said that Dolly found teachers short of both the time and the proper tools to keep quality records of student performance, and that library-based comments offer "no real context or personalization."

Morgan drew a different picture of Claude's feedback. "Claude consistently delivers the kind of clear, constructive feedback that teachers would write themselves," he said, describing it as encouraging, academically appropriate and aimed at helping students improve.

Dolly also compared Claude with other models. In Dolly's evaluations, Morgan said, Claude was more accurate than the others at generating structured outputs. The case study linked this reliability to teachers' trust that the system would format feedback consistently. It names neither the Claude version nor the other models.